**Plain-language SEO requests that trigger skills**

Typing "create a content strategy for my blog" or "audit example.com for SEO issues" is enough to start search engine optimization (SEO) work in one Claude Code plugin, with no slash command involved. Requests phrased this way cause the skills relevant to the request to activate automatically. This behavior is described in the Claude plugin marketplace listing for SearchFit SEO, which offers it alongside the plugin's slash commands.